**Q: Highest value allowed for `CLAUDE_CODE_OVERLOADED_RETRY_MAX_DELAY_MS` in Claude Code? My notes say 64000.**

Your notes predate a change. Claude Code 2.1.323, released November 12, 2026, raised the maximum of `CLAUDE_CODE_OVERLOADED_RETRY_MAX_DELAY_MS` from 64000 to 300000. To set the variable to the new ceiling:

```bash
export CLAUDE_CODE_OVERLOADED_RETRY_MAX_DELAY_MS=300000
```

The 64000 figure was the maximum before that release, so confirm your installed version with `claude --version` before relying on a higher value.